**`BetaManagedAgentsMemoryListItem`**

`BetaManagedAgentsMemoryListItem` is one item in a List Memories response of the beta Memories API for Claude Managed Agents memory stores. It is a union of two types:

```
BetaManagedAgentsMemoryListItem = BetaManagedAgentsMemory or BetaManagedAgentsMemoryPrefix
```

An item is either a `memory` (`BetaManagedAgentsMemory`) or a `memory_prefix` marker (`BetaManagedAgentsMemoryPrefix`). The marker appears when `depth` is `1`.